**Q: In the hillclimb `summary`, do `best_variant` and `headline_metric` take display names? I was going to use my labels.**

Use ids. In the optional `summary` object of `state.json`, `best_variant` is a variant id and `headline_metric` is a metric id.

```json
"summary": {
  "best_variant": "v1",
  "headline_metric": "accuracy"
}
```

`headline_metric` does two jobs. It names the metric that the `test`, `val` and `train` values, each a `SplitScore`, were computed over, and it titles the score-by-split chart in the report. Of those three splits, `test` is the headline score and is shown with confidence interval (CI) bars.